**Insight Timer in the Claude Marketplace**

Insight Timer is a library of meditation and related audio that can be added to Claude. Its entry in the Claude marketplace, at claude.com/marketplace/plugins/insight-timer, sits under the category "Emotional health & sleep" and carries an "Add to Claude" link.

The listing makes two claims about scale. It says that Insight Timer is used by 32 million people worldwide, and it calls the service home to the world's largest free library of meditation, sleep tracks, breathwork, music, and spiritual talks. Both statements are the listing's own description of Insight Timer.

Once Insight Timer is available in Claude, a person can request content in conversation. The listing names four kinds of content that a user can ask for:

1. Guided meditations
2. Breathwork
3. Ambient soundscapes
4. Dharma talks

The work is split between two places. The request is made to Claude, and the chosen content is played in Insight Timer.

The two lists on the marketplace page overlap without being identical. Breathwork appears both in the description of the free library and among the things a user can request through Claude. Sleep tracks, music, and spiritual talks are named as parts of the library, while ambient soundscapes and dharma talks are named as examples of what to ask Claude for.